**Q: `ant apply` returned a 409 on the environment in the Linear × Claude Managed Agents quickstart. If it already exists, won't `ant apply` just pick it up and still create my agent?**

It does neither. Environment names are unique per workspace, and the 409 means `quickstart-linear-assistant-env` already exists there, usually from an earlier run of the quickstart's old `agents/setup.sh`. The environment is created first, so the agent wasn't created either, and `ant apply` can't adopt an existing resource.

The guide in anthropics/claude-quickstarts gives two fixes. For a new environment, change `name` in `environments/linear-assistant.yaml` and run `ant apply agents environments` again. To reuse the existing one, delete `environments/linear-assistant.yaml`, set the existing environment's ID as `CLAUDE_ENVIRONMENT_ID` in `.env`, and run `ant apply agents`.